# Handover note for the engineer taking over our self-hosted sandbox

You are inheriting an agent on Claude Managed Agents (beta) whose tools run in a self-hosted sandbox, meaning on infrastructure that we control. Most teams should pick a cloud environment, where Anthropic secures the sandbox. Self-hosting is recommended only when tools must run on your own infrastructure, as ours must. Securing the sandbox is therefore our job, and that includes both isolation and hardening.

**Work that is now yours.** The guidance on `limited` networking, which restricts a sandbox to listed hosts, is written for cloud environments. We get the same effect by writing equivalent traffic limits into our firewall. Also plan without environment variable credentials, a kind of secret stored in a vault, because self-hosted sandboxes do not offer them.

**Two things the firewall will not catch.**

1. *MCP servers.* Firewall rules place no limit on the MCP servers that the agent declares. Read through that list yourself, and do the same for any servers that our application sets for an individual session.
2. *Web search and web fetch.* These tools execute on Anthropic's servers even though our other tools run here, so the firewall cannot restrict them. Control them through each tool's domain list, `allowed_domains` (Java, PHP: `allowedDomains`; C#, Go: `AllowedDomains`).

**What did not change when we self-hosted.** Someone may ask whether this setup alters the compliance coverage of Managed Agents or shortens how long session history is kept. It does neither. Both are the same whichever place the tools run.